Reading every step's instructions in advance wastes context and memory, so each markdown file is opened only at the moment its step is due to run, and everything in it is then followed. A failed step leads to two actions: the user is asked to retry or exit, and the current state is saved for a later resume. Claude receives both rules, the first labelled on-demand loading of subskill files, from the clinical-trial-protocol skill in the anthropics/healthcare repository that Anthropic maintains on GitHub.